Two different runtime errors can come from one outdated positional call in the Claude API PHP SDK for API version `2026-10-21`. Passing `content` before `role` produces a `TypeError` when the content is a list or the role is an enum case. Otherwise it produces an `UnhandledMatchError` that PHPStan does not flag. Naming the arguments avoids the ordering problem:

```php
MessageParam::with(role: 'user', content: 'Hello, Claude');
```

The cause is that `role` now comes first in `MessageParam::with()` and `BetaMessageParam::with()`, each of which returns the class for the given role.